**Reads stuck at 0 on Claude. Prefix supposedly identical. Next step?**

Diff the rendered prompt bytes of two requests. When `cache_read_input_tokens` stays at zero across repeated Claude API requests that should share a prefix, a silent invalidator is at work: something changes the prompt without causing any error.

Prompt caching derives its key from the exact bytes of the rendered prompt up to each `cache_control` breakpoint, in the order `tools`, `system`, `messages`. One differing byte invalidates every breakpoint at or after that position, whether it comes from a timestamp, a reordered JSON key or a different tool in the list. Compare what was sent, with `cache_control` markers stripped first, and the first divergence inside the shared region is the invalidation point.